Checking whether conversion measurement is healthy, comparing activity or investigating a regression can be done with a single connection: GA4, Google Ads or Google Tag Manager (GTM) alone is enough, and any combination of those servers also works. The skill that does this across the relevant available connections is conversion-tracking-validator, part of the HireOtto Marketing Skills plugin in the Claude marketplace.